**Lab procedure: testing a pre-warm against extended-thinking traffic**

*Purpose.* Determine whether a Claude API prompt cache pre-warm benefits an application that sends `thinking.type: "enabled"` (extended thinking) to a Claude 4.6 or earlier model or to Claude Mythos Preview, the only models that accept it.

*Background.* A pre-warm is a `max_tokens: 0` request that writes the shared prefix to the cache without generating a reply. For adaptive thinking no experiment is needed to choose settings, because the warm-up can repeat them. Extended thinking cannot be repeated, since the API rejects it in a zero-token request. The remaining question is where the chosen model renders its thinking configuration in the prompt. That placement is not stated model by model, so the pre-warm may help or may write an entry that goes unread.

*Steps.*
1. Choose a moment when no similar request has run for longer than the TTL, so that an earlier entry cannot account for a hit.
2. Send the `max_tokens: 0` request with the production system prompt and tools, `cache_control` on the last shared block, a placeholder user message, and no `thinking.type: "enabled"`.
3. Send one real request with extended thinking switched on, inside the TTL.
4. Record `cache_read_input_tokens` from that first real request.

*Timing.* The warmed entry has no extra lifetime. On the default cache, step 3 has to follow within 5 minutes, unless another re-warm is sent in between. A late request would show a miss for reasons unrelated to thinking.

*Reading the result.* Tokens read from the cache mean that the pre-warm served the real request. None read means that the cache-write charge bought no latency gain. Repeat the procedure for each model in use.